**Keeping general knowledge and using retrieved documents well**

A team adapting a model to its task may want two things: that the model keeps what it already knows, and that it makes good use of external content like retrieved documents. Fine-tuning puts the first at risk through catastrophic forgetting and is less effective at the second. The approach that preserves general knowledge and better helps the model understand outside material is prompt engineering. The Claude Cookbook RAG guide's evaluation (July 2, 2024) recorded both points as the correct answer.